With one afternoon set aside, a tech lead wonders which parts of his team's history are worth turning into test cases for Claude's work. Anthropic's "The path to an AI-native SDLC" (December 17, 2026) calls such test cases evals, meaning cases that define correct results for a team, and recommends starting from three sources:

- Incidents, reverts and fix-forwards
- Bugs that review missed
- Review comments that found real problems

The article advises using a small sample as the first eval set. The team should test Claude's work against its own code and its own reviewers, and it should keep this step short. For the tech lead, that means pulling a small sample from those three sources and comparing Claude's work with his team's code and with what his reviewers found.